# Retrospective: what delayed our MCP tunnel rollout

**Goal.** Our analytics team wanted an MCP tunnel (research preview on Claude Platform) to a reporting MCP server in our private network. The tunnel lived in the analytics workspace, which is not our organization's default. We chose programmatic access, where the tunnel stack mints short-lived API tokens from an identity provider through Workload Identity Federation, and we deployed with Docker Compose.

**Delay 1: no issuer.** Our stack presents GitHub Actions tokens, and nobody had registered an OIDC issuer for that provider. We added one on the **Issuers** tab at `platform.claude.com/keys/workload-identity` in the Claude Console. A stack using AWS IAM, Google Cloud, or a Kubernetes cluster would have needed an issuer for its provider too.

**Delay 2: workspace membership.** We had a federation rule with the `workspace:manage_tunnels` scope and assumed that was sufficient. The Tunnels API authorizes against the workspaces that the rule's service account belongs to, and ours was not a member of analytics. We added it.

**Delay 3: workspace ID.** A tunnel outside the default workspace needs its workspace ID passed at deploy time. For Compose that meant setting:

```
ANTHROPIC_WORKSPACE_ID=<analytics workspace ID>
```

The Helm equivalent is `api.wif.workspaceId`.

**Changes to our process.** Before anyone clicks **New tunnel** for a programmatic deployment, we now confirm four things:

- The person creating it has the admin role and permission to manage federation rules.
- An OIDC issuer is registered for the stack's identity provider.
- A federation rule with `workspace:manage_tunnels` exists or will be created in the dialog box.
- The rule's service account has been added to the tunnel's workspace.